Five tool calls on Claude Platform don't have to mean five exchanges of `tool_use` (Claude's request to call a tool) and `tool_result` (the output sent back). Claude can instead write one script that invokes the five functions, with the calls made from within Anthropic's code execution sandbox, where that script runs. Collapsing a chain of calls into one code block this way is programmatic tool calling.